**Since our contract gives us a discount, our agents should get more work done under the same session cap than a list-price customer's. Correct?**

No, the discount doesn't stretch the cap. A session budget in Claude Managed Agents (beta) is compared against the session's list cost, which is everything the session consumed priced at public list rates. List cost is not your contracted price. A session with a cap of `"2000"` ($20, since the amount is in cents) pauses when the list-price total reaches $20, whatever rate your organization negotiated. The discount shows up on the billing side instead: when the session pauses, your billed spend might be lower than the cap. Choose the cap by thinking in list prices, not in the amounts you see billed.